**Why a scheduled run keeps asking about an internal site**

Questions before each action on a private-network site can return during a scheduled run, even for a site that the user added under **Allowed sites** or approved with **Always allow**. Claude Desktop on third-party (3P) disregards those built-in browser exceptions in scheduled runs. The questions stop only once the user has taken part, by answering one of the run's prompts, messaging it, or launching it with **Run now**, and only if the run is a Code session in bypass permissions mode. That mode doesn't count where `mcpPersistentAlwaysAllowEnabled` is `false`.